The calculation caveat for Claude Sonnet 5.6 involves mid-conversation system messages, the `role: "system"` entries inside `messages` in the Messages API. If a question requests only a calculation's result, a system message with instructions or reference text directly after it can lead to a wrong answer. The recommended layout puts that text before the question in the same user message:

```json
{
  "role": "user",
  "content": "Each crate holds 24 bottles.\n\nHow many bottles are in 37 crates? Give only the number."
}
```